Why might a Java program ignore the value of `ANTHROPIC_BASE_URL`? A system property could be overriding it. In the Anthropic Java SDK, `AnthropicOkHttpClient.fromEnv()` looks at Java system properties as well as environment variables, and each property takes precedence over its corresponding variable.

```java
AnthropicClient client = AnthropicOkHttpClient.fromEnv();
```

The property for the base URL is `anthropic.baseUrl`, the one for the Claude API key is `anthropic.apiKey`, and the one for the auth token is `anthropic.authToken`. For credentials set outside the code, prefer the environment variables to `-D` flags, since command lines may be readable by other users of the machine.